# Reading a 400 or 413 from a seeded Managed Agents session create call

When a Claude Managed Agents (beta) session is created with `initial_events`, the list of events sent at creation, these conditions have defined status codes.

| Status | Condition | Fix |
| --- | --- | --- |
| 400 | The list has two or more `user.define_outcome` events | Keep one |
| 400 | A `user.define_outcome` event has no `rubric` | Add the `rubric` |
| 400 | File-sourced `document` content blocks number more than 100 | Reduce them to 100 or fewer |
| 413 | The request body exceeds 32 MB | Shrink the body |

The document limit is a total for the whole list. Three messages with 40 file-sourced `document` blocks each add up to 120 and are rejected, even though no single message comes near 100.

Two further rules shape the list. It may hold at most 50 events, and every event must be a `user.message` or a `user.define_outcome`. An outcome event is accepted under the same conditions that apply when one is sent to an existing session, and the content of each event follows the rules of the send events endpoint.

**What state a rejection leaves.** Validation is all-or-nothing. A list of nine valid messages and one outcome with no `rubric` fails as a unit, and no session is created. Error handling therefore has no session to clean up or resume: correct the list and issue the create request again.